Keys keep piling up at an ed-tech startup, so an engineer writes a command-line inventory that prints each Claude API key beside the workspace it belongs to. She borrows an older snippet that reads `workspace_id` from each key, and under Admin API requests sent with `anthropic-version: 2026-10-21` the field is not there.

Version `2026-10-21` removed `workspace_id` from the API keys that the Admin API returns. The replacement, `scope.workspace_id`, holds the ID of the key's workspace, and that includes the default workspace. A key scoped to the organization has no `scope.workspace_id` at all. The inventory should therefore treat a missing value as an organization-scoped key, never as a default-workspace key. In Python:

```python
workspace = key.get("scope", {}).get("workspace_id")
print(workspace if workspace else "organization-scoped")
```